With thinking in use on the Claude API, a prompt should start out without a request to think step by step. Thinking, the work Claude does before it answers, already covers what that instruction asks for. If the answers turn out shallow, the first adjustment is to raise effort, which sets how many tokens Claude spends on the whole response. Steering thinking from the prompt comes after that.